**Is a single ratio enough to report how a lever did, like "0.8 of baseline", or does the latency table want more?**

One number alone falls short. In the options table of a measured Claude API latency search (many changes weighed on an eval), the column is headed `Result: seconds, quality, cost`. It opens with the ratio to the baseline together with its interval, and quality and cost per task follow.

The choice of baseline matters as well. A pass runs a set of configurations over the same tasks, interleaved, and the baseline, which is your current setup, is always among them. Each lever's ratio is taken against the baseline from that same pass. Your "0.8" therefore needs its interval, a same-pass baseline behind it, and the quality and cost figures after it.